Before a Maven-built application can compile code that talks to Claude, the build has to know which library to fetch. Maven identifies a library by who publishes it, what it is called and which release is wanted. For the Anthropic Java SDK, the Java library for the Claude API, those answers are `com.anthropic`, `anthropic-java` and `3.24.0`, written as `groupId`, `artifactId` and `version` inside one `<dependency>` element.

```xml
<dependency>
    <groupId>com.anthropic</groupId>
    <artifactId>anthropic-java</artifactId>
    <version>3.24.0</version>
</dependency>
```